**Underscores or camelCase? Casing in a TypeScript async tools setup for Claude**

Mixed casing is correct when TypeScript code postpones a slow tool's outcome through the Claude Messages API. Fields in the request are snake_case, so the wait tool's 600-second maximum has underscores. The retry option on the client is camelCase. The wait tool object belongs in an `Anthropic.ToolUnion[]`, and the result that says "still going" is an `Anthropic.ToolResultBlockParam` whose `status` is `"running"`.

```typescript
// in tools
{ type: "wait_20261101", name: "wait", max_wait_seconds: 600 }

// client
new Anthropic({ maxRetries: 10 })
```